`drop_block_probe.py` prints the model ids found in a capture, the recorded Claude API requests it replays to test preserved thinking. Check them, because the capture must come from the target model. On a model with preserved thinking, each block's `signature` records the conversation that produced it. A block minted by a model without the feature carries no such record, so replaying that capture can never reveal a prefix break, whatever the application does to history.